The Intuit Developer plugin for Claude, which is used to build QuickBooks integrations, names two components under "What's included" in its Claude marketplace listing. The first is `build-quickbooks-app`, for building or integrating QuickBooks through the Intuit Developer Platform. The second is `connect-to-intuit-developer-platform`, which connects Claude Code or Codex to that platform and diagnoses platform-session access.